`Anthropic\Bedrock\Client` is the Anthropic PHP SDK's client for Claude on Amazon Bedrock's `bedrock-runtime` endpoint. Its `withCredentials` method takes explicit AWS credentials as `accessKeyId`, `secretAccessKey` and `securityToken`, along with a `region`. Requests go through `$client->messages->create`. For models numbered 4.6 or lower, such as Claude Opus 4.6, use the last major SDK version before API version `2026-10-21`, and pin it.

```php
<?php

use Anthropic\Bedrock;

$client = Bedrock\Client::withCredentials(
    accessKeyId: getenv('AWS_ACCESS_KEY_ID'),
    secretAccessKey: getenv('AWS_SECRET_ACCESS_KEY'),
    region: 'us-west-2',
    securityToken: getenv('AWS_SESSION_TOKEN'),
);

$message = $client->messages->create(
    maxTokens: 256,
    messages: [['role' => 'user', 'content' => 'Hello, world']],
    model: 'global.anthropic.claude-opus-4-6-v1',
);
echo $message->content[0]->text;
```